**Q: I registered a tool called `ticket` in my Claude Code mod, so I filter my hook on `{ tool: 'ticket' }`, correct?**

No, the filter needs the tool's full name, which is longer than the one you passed to `$.tool.register`. Claude sees the tool under a name built from four parts: `mcp__`, your plugin's name, two underscores, and the registered name. If your plugin is called `my-mod`, then `ticket` becomes `mcp__my-mod__ticket`.

Use that full name in the `tool.call` hook, which handles Claude's calls to the tool:

```javascript
on('tool.call', { tool: 'mcp__my-mod__ticket' }, async ($, e) => {
  const response = await $.http.fetch('https://tickets.example.com/api/' + encodeURIComponent(e.id))
  return { result: response.ok ? response.text : 'Lookup failed with status ' + response.status }
})
```

The registration itself keeps the short form, `name: 'ticket'`.